**The three families of resources in the Anthropic Terraform provider**

Resource types in the Anthropic Terraform provider, which is in beta, fall into three groups.

The first group covers Claude Managed Agents. It includes `anthropic_beta_agent`, `anthropic_beta_environment`, `anthropic_beta_vault`, `anthropic_beta_vault_credential`, `anthropic_beta_memory_store`, `anthropic_beta_memory`, `anthropic_beta_deployment` and `anthropic_skill`. No session type belongs here, because Terraform doesn't create sessions. An application starts them, or a deployment starts them on its schedule, and a configuration passes along the IDs they need through outputs.

The second group is for Managed Agents on Amazon Bedrock, which has types of its own: `anthropic_beta_bedrock_agent`, `anthropic_beta_bedrock_memory_store` and `anthropic_beta_bedrock_memory`. A provider block with `platform = "bedrock"` uses only these.

Organization resources form the third group. Workspaces and their people are `anthropic_workspace` and `anthropic_workspace_member`. Service accounts use `anthropic_service_account` and `anthropic_workspace_service_account`. Federation is described by `anthropic_federation_issuer`, `anthropic_federation_rule` and `anthropic_federation_rule_workspace`, and `anthropic_external_key` represents an external key. For further types and for the data sources, consult the Terraform Registry.

The boundary between the first and third groups limits what one run can do. The provider signs in before it plans, and the credential determines which workspace it acts in. A single `terraform apply` therefore cannot create an `anthropic_workspace` and also manage Managed Agents resources inside it. Such a setup takes two configurations. The second runs with a credential for the new workspace and sets `workspace_id` in its provider block, which makes the provider stop if that credential acts somewhere else.